**`/init` in Claude Code**

`/init` initializes a project by creating a `CLAUDE.md` guide for Claude Code. Setting `CLAUDE_CODE_NEW_INIT=1` changes it into an interactive flow that also walks through skills, hooks, and personal memory files.

```
CLAUDE_CODE_NEW_INIT=1
```

When `/init` finds configuration from OpenAI Codex or Google Gemini CLI, it offers to bring that configuration over using `/import`, the Claude Code command that imports settings from other coding tools.